**The Claude Opus 5.6 model card and the retention switch**

The Claude Opus 5.6 card, found among AWS's Anthropic model cards, gives the instructions for turning on 30-day data retention in Amazon Bedrock. An account needs those steps when two things are true together: its data retention is off, and it has no confirmation for zero data retention. In that state Amazon Bedrock refuses requests to Claude Opus 5.6. Open the card and follow what it says to enable retention.